The skill authoring reference in Anthropic's Small Business plugin (`skill_authoring.md`) warns that two patterns break Cowork's YAML parser, and tells authors to avoid both. The first is a skill description that contains both square brackets and pipes; usage should be written in prose instead. The second is a bold-wrapped placeholder, meaning double asterisks around a square-bracketed word, especially inside a fenced code block. Plain angle brackets are the replacement for placeholders, as in the reference's own `<name>` and `<topic>`.